**Course correction through repeated tool calls**

Correcting a wrong turn and polishing a result both require more than one attempt. An agent built on Claude gets those attempts by executing its tools again and again. Meeting the success criteria ends the run, and so does an error or arrival at the iteration limit. The Claude Academy course "Claude with Amazon Bedrock" describes this quality as focused tool sets running in loops.